You have saved new SMTP settings, or added your certificate authority's certificate, on a self-hosted Claude Managed Agents server. One action remains in either case, which is to restart the server. Think about the timing first: the daily risk detection check, which looks for new high-risk sessions, fails if it is running when the restart happens.